The `/claude-api` skill in Claude Code was updated in version 2.1.304 on October 19, 2026, for work on Claude Platform on AWS. The update had the skill use the `ant` CLI, a command-line tool, on that platform. Before this release, the skill fell back to the SDK or to curl on Claude Platform on AWS.